**Exercises: file IDs in the Compliance API, with answers**

Background: in Claude Platform's Compliance API, a chat message can carry a `files` array and a `generated_files` array. Two endpoint groups take file IDs in the path: the file endpoints (`/v1/compliance/apps/chats/files/*`) and the generated-file endpoints (`/v1/compliance/apps/chats/generated-files/*`).

**1. A message's `generated_files` array mixes `claude_file_...` and `claude_gen_file_...` IDs. Where do the content requests go?**

All of them go to the generated-file endpoints, which accept every ID in that array in either form. The same holds for metadata requests.

**2. A script sends `claude_gen_file_01TbR8wAcCeFhJkLnPqStUvX` to a file endpoint. What comes back?**

The response is a 400 `invalid_request_error`:

```text
Invalid claude_file_id format: 'claude_gen_file_01TbR8wAcCeFhJkLnPqStUvX'
```

A `claude_file_...` ID from the same array would have been accepted there.

**3. Which group takes a `claude_proj_file_...` ID?**

The file endpoints do. They accept project file IDs along with the IDs in `files`.

**4. A chat ID ends up in the path of a generated-file request. What is the message?**

The ID is not in an accepted form, so the 400 reads, for example, `Invalid claude_gen_file_id format: 'claude_chat_01H5CWunD7RpVJ5bHa8RCkja'`.

**5. Can the file from exercise 2 be deleted by itself?**

No. The API offers no standalone delete for a file with a `claude_gen_file_...` ID.

**6. An ID from `generated_files` goes to a generated-file endpoint and still fails the format check. Why?**

With the endpoint correct, the ID itself has been cut short or changed. Go back to the response that returned it and copy it again.